Say a Claude Messages API request declares the wait tool and lists two fallback models, one of which lacks async tool support. The developer can remove that model or substitute a supporting one. If neither of the two supported async tools and both were removed, the request should omit `fallbacks` altogether. Until the list is corrected, the API rejects the request before calling Claude, with a 400 error containing `uses async tools, which that model does not support`.